Suppose a pull request adds a new agent file, the merge lands, and CI creates nothing. A likely cause is that the job ran `ant apply --yes` with no path. Without one, the Claude CLI only handles files that the lockfile, `claude-lock.json`, already tracks, and the new file isn't among them. For post-merge runs on the default branch to pick up additions, the project directory has to be named:

```bash
ant apply --yes    # tracked files only; skips a newly added one
ant apply --yes .  # names the project directory
```